The agreement-terms skill, part of the Turbooffice plugin for Claude, handles two aspects of a real estate deal in TurboOffice: the deal's pricing and the period of its agreement. On pricing, it can move a listing or a buy deal to another pricing plan and adjust the commission or a fee. On timing, it can extend or shorten the listing or engagement period.